**Even with one tiny tool defined, my Claude API input count rises by a few hundred tokens. What's padding it?**

That is the tool use system prompt. As soon as `tools` contains at least one tool, the Claude API automatically includes a special system prompt that enables tool use, and its tokens are added to your tool definitions and your normal input and output tokens when the cost is calculated.

Its size depends on two things: the model, and whether `tool_choice` is `auto`/`none` or `any`/`tool`. On Claude Opus 4.8, for instance, it is 290 tokens with `auto` or `none` and 410 tokens with `any` or `tool`. The count is 0 when a request provides no `tools` and uses a tool choice of `none`.